**`BotDelegate::onSessionLeave()`**

`onSessionLeave()` is the session-leave callback of `BotDelegate`, the event-handling class in the Zoom plugin's Linux Video SDK session-join example. It does two things: it logs `[EVENT] Session left` and sets `running_` to false. That member is declared as `std::atomic<bool>` in `BotDelegate.h`, starts as true in the constructor, and is the value that `isRunning()` returns.

```cpp
void BotDelegate::onSessionLeave() {
    printf("[EVENT] Session left\n");
    running_ = false;
}
```